A company selling a white-label booking assistant to hair salons needs a separate configuration for each salon that signs up, generated automatically from a signup form. It also has one internal support assistant whose prompt the staff edit themselves. Claude Managed Agents offers two equivalent ways to define an agent, the persisted configuration that sessions reference by ID. One is a version-controlled file synced with the `ant apply` CLI command, and the other is the SDK's `agents.create()` call, its in-code equivalent. `agents.create()` fits programmatic provisioning, so the signup flow calls it once per new salon and stores the ID in the database, never once per conversation. Files plus `ant apply` are preferred for anything a human maintains, so the internal support assistant is defined as a file in the repository.